A long conversation with Claude on Bedrock's `bedrock-runtime` endpoint can be summarized when you ask for it, provided the model is a supported one and the call goes through the InvokeModel API. The beta is compaction on demand, shown here with Anthropic's Python SDK, which calls InvokeModel:

```python
from anthropic import AnthropicBedrock

client = AnthropicBedrock(aws_region="us-west-2")

response = client.beta.messages.create(
    model="global.anthropic.claude-opus-4-6-v1",
    max_tokens=16000,
    betas=["compact-2026-09-04"],
    messages=[
        {"role": "user", "content": "Name the main entities for a library app."},
        {"role": "assistant", "content": "Book, Member, and Loan."},
        {"role": "user", "content": "Now suggest field names for Loan."},
    ],
    compaction={"type": "summarize"},
)
```

For this 4.6 model, install the SDK with `pip install -U "anthropic[bedrock]<2"`. A second beta reached through InvokeModel is Resumable Messages.